A workshop facilitator has made two things with Claude: a deck she wants to keep editing in a presentation app, and an early concept she wants her whole team to gather around. Both came from Claude Design, Anthropic's product for turning a description into a visual, which connects with Gamma and Miro.

For the deck, Gamma says it built its connection with Anthropic "so anything you design in Claude can move straight into Gamma, fully editable, the moment you want to take it further." For the concept, Miro describes itself as a shared canvas built for collaboration. Miro says that connecting with Claude Design "means a concept can land on that canvas early, ready for the whole team to refine and build on together."